`credential_host_unreachable_error` is a type of `session.error` event in Claude Managed Agents. It means a vault credential allows a host that the environment's networking does not. The debugging guide of the road trip planner quickstart (anthropics/claude-quickstarts) gives the fix: both `allowed_hosts` lists, the credential's and the environment's, must name the vendor host. That quickstart's environment limits networking to `developer.nps.gov` and `api.windy.com`.